Managed Agents, Managed Agents on Amazon Bedrock and Organization are the three kinds of resource type in the Anthropic Terraform provider (`anthropics/anthropic`, in beta, so expect breaking changes). The first kind includes `anthropic_beta_agent` and `anthropic_skill`. The second includes `anthropic_beta_bedrock_agent`. The third includes `anthropic_workspace` and `anthropic_federation_rule`. These examples are not the full catalog: the Terraform Registry page for the provider lists the remaining resource types, along with the data sources, and each resource's page there gives its arguments.